**Design note: tracing scopes in a Java service that calls Claude**

Our service reaches the Claude API mostly through the Anthropic Java SDK, with one component on raw HTTP. OpenTelemetry settings are applied at the process, client, call and raw request levels.

**Process.** At startup we build a tracer provider, the object that creates spans, that logs spans to the console, and register it globally before creating a client. After the calls are done we invoke `tracerProvider.close()`.

```java
var tracerProvider = SdkTracerProvider.builder()
    .addSpanProcessor(SimpleSpanProcessor.create(LoggingSpanExporter.create()))
    .build();
OpenTelemetrySdk.builder()
    .setTracerProvider(tracerProvider)
    .setPropagators(ContextPropagators.create(W3CTraceContextPropagator.getInstance()))
    .buildAndRegisterGlobal();
```

**Client.** The main client names that provider explicitly and runs in the `CONTENT` content mode, on top of the options read by `fromEnv()`.

```java
var envOptions = OpenTelemetryOptions.fromEnv();
var client = AnthropicOkHttpClient.builder().fromEnv()
    .openTelemetry(envOptions.toBuilder()
        .tracerProvider(tracerProvider)
        .traces(envOptions.traces().toBuilder()
            .contentMode(OpenTelemetryContentMode.CONTENT).build())
        .build())
    .build();
```

**Call.** A conversation ID is attached to one request through `RequestOptions`, so a shared client can serve many conversations.

```java
client.messages().create(params, RequestOptions.builder()
    .openTelemetry(OpenTelemetryRequestOptions.builder().conversationId("conv_42").build())
    .build());
```

**Raw request.** The component without the SDK links API spans to our traces by writing the active span's trace context into its outgoing headers, where `requestBuilder` is its `HttpRequest.Builder`:

```java
W3CTraceContextPropagator.getInstance().inject(Context.current(), requestBuilder, HttpRequest.Builder::header);
```